`client.user_profiles.retrieve()` in the Python and Ruby SDKs retrieves a Claude API user profile through `GET /v1/user_profiles/{id}`. After a user profile event from the organization webhooks beta (delivery isn't live), use the event's `data.id` to see what changed. The equivalents are:

- TypeScript: `client.userProfiles.retrieve()`
- Go: `client.UserProfiles.Get()`
- Java: `client.userProfiles().retrieve()`
- C#: `client.UserProfiles.Retrieve()`
- PHP: `$client->userProfiles->retrieve()`
- Rust: `client.user_profiles().retrieve()`
- CLI: `ant user-profiles retrieve`